Of Anthropic's two routes for building with Claude, the Messages API is the lower-level one: it gives direct model prompting access, which suits custom agent loops and fine-grained control. The second route, Claude Managed Agents (in beta), is a pre-built agent harness that a developer configures and that runs in managed infrastructure. A harness here means the machinery that drives Claude through a task and runs its tools. Managed Agents fits long-running tasks and asynchronous work best.